When established Agent Skills stop activating on their usual queries after a new Skill arrives, a possible cause is that the newcomer has an overly broad description and is taking their triggers. A trigger here means a Skill being activated by Claude for a query. The pre-deployment check aimed at this kind of harm, where one added Skill makes other Skills perform worse, is called coexistence evaluation.